Microsoft Foundry exposes the Claude API's List Skill Versions endpoint under the Foundry resource's own hostname, `$ANTHROPIC_FOUNDRY_RESOURCE.services.ai.azure.com`, with an `/anthropic` prefix before `/v1/skills/$SKILL_ID/versions`. The request authenticates with an `api-key` header that holds `$ANTHROPIC_FOUNDRY_API_KEY`, and it sends `anthropic-version: 2026-10-21` as well. The call lists the versions of the skill named in the path.

```bash
curl https://$ANTHROPIC_FOUNDRY_RESOURCE.services.ai.azure.com/anthropic/v1/skills/$SKILL_ID/versions \
    -H 'anthropic-version: 2026-10-21' \
    -H "api-key: $ANTHROPIC_FOUNDRY_API_KEY"
```